A list of hourly forecasts was the example that motivated SEP-2106, the Final Model Context Protocol (MCP) proposal created on 2026-01-06, because `structuredContent`, a tool's structured result, previously had to be an object:

```json
[
  { "hour": "09:00", "temp": 68, "conditions": "sunny" },
  { "hour": "10:00", "temp": 72, "conditions": "partly cloudy" },
  { "hour": "11:00", "temp": 75, "conditions": "cloudy" }
]
```

The `everything` server's demo tool that returns this array unwrapped is `get-weather-forecast`. It declares `z.array(HourlyForecastSchema)` as its result schema, `outputSchema`, which puts the array type at the root. Pre-SEP clients may reject arrays, so a serialized `TextContent` fallback is mandatory for servers that send them.